`file_id` in a file resource tells Claude Managed Agents which uploaded file to mount into a new session. It takes the ID from the upload and sits beside `type: 'file'` and `mount_path`, which must be an absolute path. The resource goes in the `resources` array of `client.beta.sessions.create`, shown here in the TypeScript SDK:

```ts
const uploaded = await client.beta.files.upload({ file })
const session = await client.beta.sessions.create({
  /* ... */
  resources: [{ type: 'file', file_id: uploaded.id, mount_path: '/data.csv' }],
})
```